A data-migration agent has run for sixty turns with prompt caching on. The operator then adds one sentence about parameterized SQL to the top-level `system` field, and the next request reprocesses the entire history.

Prompt caching in the Claude API matches the request prefix byte for byte, in the order `tools`, `system`, `messages`, so an edit near the start misses the cache for all that follows. A mid-conversation system message avoids the miss. On a supported model such as `claude-opus-5-6`, the agent appends the rule to `messages` after the latest user turn:

```json
{ "role": "system", "content": "From now on, write all SQL as parameterized queries." }
```

The turns already cached remain byte-identical. Provided caching is enabled with `cache_control`, the request carrying the new rule reads those turns from cache, and only the new material is processed as fresh input.